Near the end of a long setup session, an in-house attorney at a food manufacturer realizes she may have scrolled past a question or two. She doesn't want to discover weeks later that her monitor ran on blanks she never noticed.

Before the practice profile (the configuration holding her watchlist and materiality thresholds) is written, the cold-start-interview skill of Anthropic's regulatory-legal plugin has Claude review the whole interview. Claude lists every question that was skipped or answered with a placeholder and says: "Before I write your configuration, here's what's still open: [list]. Want to fill any of these now, or leave them as placeholders?" It then waits for her answer before writing. The skill forbids writing the profile with silent gaps: each placeholder must be her deliberate choice to skip, never a question that went by unanswered.